**Done with my Claude Admin API session in the `ant` CLI. How do I put things back the way they were?**

There are two things to restore: the active profile and the shell's environment variables.

For the profile, if you have one besides the profile you used for the admin sign-in, reactivate whichever was active before. When that was `default`:

```bash
ant profile activate default
```

If no other profile exists, run the following so the admin one doesn't remain active. It revokes the tokens on the server and removes every profile and credential:

```bash
ant auth logout --all
```

The variable changes affected only the shell where you made them. Close that shell, or keep it and unset `ANTHROPIC_AUTH_TOKEN`, then set `ANTHROPIC_API_KEY` again if you use it.